Jonas, a backend developer, is writing a form where colleagues pick one of the organization's registered encryption keys and click a button to test it. He wonders what the button must send and how wide to make the database column that stores the key's identifier.

The Claude API's Validate External Key endpoint, which tests an external key config against the customer's KMS (key management service), needs a single path parameter: `external_key_id`. It is a string holding the ID of the External Key, and its maximum length is 2048. The value goes straight into the URL:

```
POST /v1/organizations/external_keys/{external_key_id}/validate
```

Jonas substitutes the chosen key's ID for `{external_key_id}`, stores it as a string rather than a number, and lets his column and input check accept up to 2048 characters so that no valid ID is cut short.